**Pause project in Cowork**

**Pause project** is in a Cowork project's settings, under **Advanced**. It is available if the organization deploys Claude Desktop with its own model provider and has turned on the project coordinator. Choosing it stops Claude's work in the project, and the project's scheduled tasks and reminders wait. After **Resume**, a one-time task whose time passed more than a day ago is turned off instead of running late. A reminder that Claude set in a thread still comes, late.